**Onboarding memo: checking enforced settings without Console access**

To a new teammate,

You asked how we confirm that each of our Claude organizations still matches the baseline we wrote down, given that you have no administrator login for the Console. You don't need one. The Claude Compliance API has an endpoint called Get effective organization settings, meant for attesting that retention windows, content redaction, single sign-on enforcement, the IP allowlist, and session-duration controls agree with a documented baseline.

The path is `GET /v1/compliance/organizations/{org_uuid}/settings`, and each call covers a single organization. Pick one of the linked organizations, meaning those that sit under our parent organization. Asking about the parent itself doesn't work, because it is not a valid target.

Authenticate with a Compliance Access Key, the credential type that the Compliance API accepts. The key goes in the `x-api-key` header and must hold the scope `read:compliance_org_data`. Without that scope, the answer is 403 Forbidden. Send the version header as well:

```bash
curl --fail-with-body -sS \
  "https://api.anthropic.com/v1/compliance/organizations/91012d09-e48b-438e-a489-1bebfd8fa6f9/settings" \
  -H "x-api-key: $ANTHROPIC_COMPLIANCE_ACCESS_KEY" \
  -H "anthropic-version: 2026-10-21"
```

Replace the UUID with the one for the organization you are checking.

Expect some values to disagree with what an administrator remembers choosing. "Effective" means the state that is enforced, and four things are applied on top of the configured choice to produce it:

- regulatory restrictions, with HIPAA as one example
- rules about which features are available
- defaults that come from the organization's type
- dependencies between features

When you find such a gap, compare our baseline with the returned value, since that is the one in force, and then ask the administrator what they had set.